Suggested edits to a privacy policy should rest on the real document, because the commitments stored under `## Privacy policy commitments` in the config CLAUDE.md are only a summary. The document's location sits under `## Outputs`, next to the outputs folder path and last sweep date. Applicable regimes (GDPR, CCPA / CPRA, other state consumer privacy laws, GLBA, HIPAA, FERPA, COPPA, VPPA, CPNI and so on) come from `## Regulatory footprint` beneath `## Who we are`. Loading these three headings is how policy-monitor, in Anthropic's privacy-legal plugin, establishes its current state.